Dozens of marketing assets can land in a single review queue at Anthropic during the days before a product launch, all under a tight deadline and in addition to the regular flow of collateral. The reason is that nothing of this kind goes public unchecked: every blog, landing page, email and other collateral item needs review before release. The group that performs that pre-release review is Anthropic's legal team, according to the company's post on Claude Tag dated August 28, 2026.